**My Python agent dies when the conversation gets too long. Can it get past the 200k token limit?**

Yes, with automatic context compaction. The Claude Cookbook recipe "Automatic context compaction", published November 24, 2025, describes it as a feature of the Anthropic Python SDK. You set a token threshold, and once usage goes over it, the SDK compresses the conversation history into a summary and carries on from there. The window itself doesn't get bigger. The history is shrunk, and that is what lets a long-running agentic task continue beyond the typical 200k token context limit. The recipe calls for Anthropic SDK 0.74.1 or later and uses the `compaction_control` parameter. If you run Opus 4.6, it recommends server-side compaction instead.